Label copy for a craft brewery is drafted by an agent and sent to the print queue whenever the job stops. Last week a half-written draft went through, because the code treated a breakdown the same as a finish.

Claude Managed Agents distinguishes the two through `stop_reason.type` on the `session.status_idle` event. `end_turn` is normal completion. `retries_exhausted` is a terminal failure: leave the stream loop, then look up the error state with `sessions.retrieve()`. In the TypeScript SDK:

```ts
let reason
for await (const event of stream) {
  if (event.type === 'session.status_terminated') break
  if (event.type === 'session.status_idle') {
    if (event.stop_reason.type === 'requires_action') continue
    reason = event.stop_reason.type
    break
  }
}
if (reason === 'retries_exhausted') {
  console.error(await client.beta.sessions.retrieve(session.id))
}
```

The brewery should send copy to print only when `reason` is `end_turn`. The loop also exits on `budget_reached`, which is a pause at the spend cap and does not indicate completion.